`GET /v1/compliance/groups/{group_id}/members` is the List Compliance Group Members endpoint of the Claude API. A call to it returns the members of a single group, the one identified by the `group_id` segment of the path. The method is GET, and the full URL starts with `https://api.anthropic.com`. Each member comes back as an object inside the response's `data` array, carrying that person's user ID, email address and membership timestamps.